Staying on a specific Sonnet release that predates Claude Sonnet 5.6 means using the exact Claude API identifier for that release. A developer who says "sonnet 4.6" needs `claude-sonnet-4-6`. One who says "sonnet 5" needs `claude-sonnet-5`, which has no minor version suffix, and a request for "sonnet 5.5" calls for `claude-sonnet-5-5`.